A podcast platform has a producer agent on a capable model and a cheaper worker agent that summarizes transcripts with a small tool set. The point of the worker is savings, yet the producer can still define its own helpers on its own model.

Claude Managed Agents (beta) closes that path with `inline_agents`, the default-on setting that lets a coordinator define helpers using its model and all its tools. When a roster exists to pin cheaper workers or narrow tool sets, set `subagents.inline_agents` to `{"type": "disabled"}`. With dynamic workflows on, meaning runs that handle many-piece jobs, the same setting is needed under `workflows`, with the workers listed in `workflows.predefined_agents`. A Python fragment:

```python
multiagent={
    "type": "multiagent_20261001",
    "subagents": {"type": "enabled", "predefined_agents": [summarizer.id],
                  "inline_agents": {"type": "disabled"}},
    "workflows": {"type": "enabled", "predefined_agents": [summarizer.id],
                  "inline_agents": {"type": "disabled"}},
}
```

Amazon Bedrock does not accept this block type.